Tearing down a federation setup on the Claude API has to start with the rule, because the API won't archive a service account or an issuer that a non-archived rule still points to. Terraform follows that order when the rule refers to the other resources by reference instead of by pasted ID. With Anthropic's Terraform provider, the two arguments to write this way on `anthropic_federation_rule` are `target.service_account.service_account_id` and `issuer_id`.

```hcl
target = {
  service_account = { service_account_id = anthropic_service_account.ci.id }
}
issuer_id = anthropic_federation_issuer.github.id
```